`references/formulas.md` is the formula reference of the 3-statement-model skill, which belongs to the model-builder agent plugin in Anthropic's GitHub repository anthropics/financial-services. Among its contents are standard layouts for the three financial statements: the balance sheet, the cash flow statement and the income statement. It also lists check formulas that confirm these statements agree with one another and with supporting schedules such as the net operating loss (NOL) schedule. The file says its formulas are to be used unless the user specifies otherwise.